**I asked for inherited settings from the Claude Tag API, and the source for reply mode just says `default`. Did something fail to load?**

Nothing failed. In the Claude API's beta Claude Tag responses, `sources.reply_mode` names the settings level that `reply_mode` comes from, which is the channel when the channel stores a reply mode. With `include_inherited=true` and no stored mode, the source is `default`, meaning that no level sets a value and the built-in default applies:

```json
{
  "sources": {
    "reply_mode": {
      "type": "default"
    }
  }
}
```

An unreadable settings level looks different. With `include_inherited=true`, the List Slack Workspaces request fails with 503 in that case.